**`anthropic-beta` header for Get Cost By Dimension**

The `anthropic-beta` header opts a request into the Claude API's Get Cost By Dimension endpoint, which reports an organization's cost in USD across a date range. Because the endpoint is in beta, every call must carry the value `analytics-usage-cost-2026-08-24`. The `anthropic-version` header is optional here. The caller also needs an API key with the `read:analytics` scope or an Admin API key, which this example leaves out.

```http
GET /v1/organizations/analytics/cost?starting_at=2026-09-01T00:00:00Z
anthropic-beta: analytics-usage-cost-2026-08-24
```